Direction matters when handing a Claude conversation from one model to another. Going from Claude Opus 5.5 to Claude Fable 5.1 keeps the Opus reasoning readable; going the opposite way leaves the Fable thinking blocks unread. Greater capability in the target model is no guarantee either, as a model accepts returned reasoning from only certain other models. Check the specific source and target ahead of time. The Claude API feature behind these pairings is preserved thinking.